`kid` alone is not enough to select a key when manually verifying an ID token from the Sign in with Claude beta; the key's `alg` must match the header as well. If none of the fetched keys matches on both, the app fetches the keys again from `jwks_uri`, because Anthropic's keys rotate. A token that still has no matching key after the second fetch is rejected.